An MCP server that Jonas uses with Claude Code keeps asking him to type his username into a small box. He wants a script to fill it in but doesn't know what the field is called.

The request tells him. An `Elicitation` hook runs when an MCP server asks for user input, and form mode is the most common case. The input includes `"mode": "form"` and a `requested_schema` describing the fields:

```json
{
  "hook_event_name": "Elicitation",
  "mcp_server_name": "my-mcp-server",
  "message": "Please provide your username",
  "mode": "form",
  "requested_schema": {
    "type": "object",
    "properties": {
      "username": { "type": "string", "title": "Username" }
    }
  }
}
```

The property names in that schema are the keys of his answer. His hook exits 0 and prints the following, and no dialog appears:

```json
{
  "hookSpecificOutput": {
    "hookEventName": "Elicitation",
    "action": "accept",
    "content": { "username": "jonas" }
  }
}
```